Musicians using a practice app load a long theory workbook and ask Claude about it. Some fire off questions a minute apart, while others play for half an hour between questions. The developer must decide how long the workbook stays stored for reuse.

Claude's prompt caching offers two durations, trading write price against lifetime. The 5-minute cache write costs 1.25x the base input price and saves money after one read. The 1-hour write costs 2x and saves money after two reads. On Claude Opus 5.6, with base input at $4 per million tokens, the writes cost $5 and $8. A cache read (hit) has the same duration as the write that preceded it.

Rapid questioners are served by the cheaper 5-minute write. Half-hour gaps call for the 1-hour write, provided that at least two reads follow.